**Can we get stronger access control on internal tools without re-architecting them first?**

You can, with an identity-aware access proxy. Anthropic's guidance "Preparing your security program for AI-accelerated offense" acknowledges that full zero trust, where every request between services is authenticated and authorized as if it came from the internet, is a multi-year program. The proxy is a practical step meanwhile: it puts device-verified access, gated by multi-factor authentication (MFA), in front of internal services without a fundamental change to their architecture. Each major cloud provider offers a native option. For on-premises or multi-cloud environments, Anthropic notes that several open-source and commercial alternatives exist.